Chat and Cowork unified, the admin setting for the new unified Claude experience on Enterprise plans, keeps the conversation on record. A conversation starts as a chat and may move into a Cowork cloud session for agentic work, and five things work from that conversation: chat history, sharing, export, the Compliance API, and the organization's data retention setting.